**Five platforms, nine models, one beta header**

Keeping thinking valid in turns that follow an API-written summary is possible, in beta, on Microsoft Foundry, Claude Models on Google Cloud (Google managed), Claude Platform on AWS, Amazon Bedrock and the Claude API. Haiku has one supported version, `claude-haiku-5-5`. The other families have two each: `claude-sonnet-5-5` and `claude-sonnet-5-6`, `claude-opus-5-5` and `claude-opus-5-6`, `claude-mythos-5-1` and `claude-mythos-5-2`, `claude-fable-5-1` and `claude-fable-5-2`. This capability is compaction with preserved thinking, and its beta header is `compact-2026-09-04`.